Three minutes pass after an Inference hooks circuit breaker trip before Anthropic begins testing your AI security server again. From then on, a test arrives at most about once a minute. Your server doesn't have to allow it, since a deny is equally valid and also resets the breaker so that enforcement resumes. A webhook failure, for example a non-200 status, leaves the breaker tripped until a later test succeeds. These tests, part of a feature available only to Claude Enterprise organizations, are the automatic recovery checks.